A poll of Nikolai's customers came back split. Some want his bug-tracking product available in Claude, others in ChatGPT, and the engineers among them work in Visual Studio Code or Cursor. His first plan was four separate plug-ins, each with its own maintenance burden.

One integration built on the Model Context Protocol (MCP) is the better fit. MCP is an open protocol supported across a wide range of clients and servers. AI assistants like Claude and ChatGPT support it, as do development tools like Visual Studio Code, Cursor and MCPJam, along with many others. That breadth makes it easy to build once and integrate everywhere. Nikolai would create a single MCP server, the component that exposes data and tools, for his bug tracker. All four applications that his customers named support MCP, whose clients are applications that connect to MCP servers.